**Questions and answers: ordering and tracking work in an AI code migration**

These answers follow Anthropic's July 16, 2026 article on running large-scale code migrations with Claude Code, which sets out a six-step process.

*How does a team know which files to migrate first?*
A dependency map, built in step 1, shows the order and which files should share a batch. Some languages and codebases supply explicit manifests. Legacy codebases and many popular languages, C/C++ and Python among them, do not, so their dependencies must be discovered and mapped.

*Can Claude Code build the map?*
Yes. It can deploy agents to create and run a deterministic script for the purpose. The Migration starter kit includes a prompt whose workflow forms a review-and-fix loop, though the kit is a generalized template and not what the Bun Rust port or Mike Krieger's TypeScript port ran on.

*What tracks progress during translation in step 3?*
A batch script checks whether each translated file exists on disk and divides the remaining files into batches for implementer agents. The migration is resumable by construction because this queue is rebuilt from disk every time.

*What happens to code that an agent is unsure about?*
It is flagged with `// TODO(port): <reason>` and handled in step 4. The article also notes, without attributing it to a specific model, that agents here can be overly cautious about how much they do. The suggested fix is a blunt, emphatic instruction explaining that the compiler will catch mistakes in the next step.

*Does compilation always wait for step 4?*
No. Step 4 may often dissolve into step 3, depending on language and migration size. Krieger ran the TypeScript compiler in every loop because a unit checks in seconds, while Jarred Sumner deferred cargo, which takes minutes.